You configure one vault credential a single time, and from then on Anthropic obtains an access token whenever a Claude Managed Agents agent needs one for the MCP server. The token comes from the server's authorization server, in exchange for a short-lived JWT (JSON Web Token) that Anthropic signs when a session makes the call. That JWT names the agent along with your organization, and it's known as the grant. The credential has type `wag`, and the feature is workload authorization grants, a request-only beta on the Claude API.